**Fields of a user preference record**

`conversation_preferences`, `cowork_global_instructions` and `user` make up a record from the Claude Compliance API user preferences endpoint (beta, Claude Enterprise organizations only). The first holds **Instructions for Claude** from claude.ai, the second holds **Global instructions** from Cowork, and `user` has `id` and `email_address`.

```json
{
  "user": {
    "id": "user_01WxYzAbCdEfGhJkMnPqRsTu",
    "email_address": "priya@example.com"
  },
  "conversation_preferences": "Keep answers brief and cite sources.",
  "cowork_global_instructions": null
}
```

Because both settings are account-level, the text is identical under every Claude Enterprise organization the member belongs to.